An Enterprise Admin API key, which a program uses to manage a Claude Enterprise organization within what the key's scopes allow, is deleted in claude.ai. The page is API settings, at https://claude.ai/admin-settings/api-access, reached through **API** under **Organization settings**. In a replacement, delete the old key there once the program runs successfully on its new key.